CMEK, short for customer-managed encryption key, affects Bundle requests in the Claude Tag API (beta, Claude Enterprise organizations only) at two levels. For an organization that uses such a key, a request that adds returns `403` `compliance_configuration_restricted`, `400` `cmek_operation_unsupported`, or `400` `cmek_not_ruled_out`, and a request that only removes can return `403`. For an organization that is approved for CMEK, or whose setup keeps Anthropic from ruling out a key, adding returns `400` `cmek_not_ruled_out` and removing is allowed.